`MockTravel`, defined in `api/mock_travel.py`, is the `StorefrontBackend` of the ACME Travel example in anthropics/commerce-agents, built over the demo's fixtures. It enforces a `travel_date` filter as availability. A dated result comes back as a quote carrying `free_cancellation_until` if the item is refundable, a `date_flex` rate strip, and `units_left_for_dates` when three or fewer rooms remain. The first `add_to_cart` of a stay books the nights planned in the itinerary (`TripPlan`).